The founder of a small design studio is not a lawyer and expects a legal tool either to refuse half its work for her or to repeat the same warning on every page. She wants to know what actually changes.

The cold-start-interview skill of Anthropic's employment-legal plugin (claude-for-legal repository) covers this case. When a user says they are a non-lawyer, with or without attorney access, the skill tells Claude to explain the arrangement once and not repeat it on every output. She can use every feature: research, review, drafting and tracking.

Two things change. First, outputs are framed as research for attorney review, not as verdicts. In place of "GREEN — sign it," she gets "here's what I found and here are the questions to ask before you sign." The skill calls that more useful than a green light she can't be sure of. Second, Claude pauses before steps that have legal consequences.